Fax.Plus, the fax plugin in the Claude marketplace, lists six tools for contacts and contact groups. Three concern contacts: `create-contact`, `list-contacts` and `delete-contact`. The other three concern contact groups: `create-contact-group`, `list-contact-groups` and `delete-contact-group`. Each set follows the same pattern in its names, with one create tool, one list tool and one delete tool.